A platform engineer has a nightly script that resumes an earlier Claude Code session with the `-p` flag. One morning the job is marked failed with exit code 1. A teammate had asked Claude to end that session the day before.

Claude ended it with the EndConversation tool, and Claude Code records that ending in the session's transcript. Because the record persists, resuming the session brings the lock back. The session's history is not deleted.

In non-interactive mode, which is what `-p` selects, resuming an ended session produces an error and exits with code 1. That exit code keeps a script from treating the ended run as a success, which is why the nightly job reported a failure.